A member connecting the Claude add-in for Excel, PowerPoint, Word, or Outlook to an Enterprise Admin Console organization matches a code between the add-in and a browser page. Matching codes lead to "Connect", as does typing the code when the page requests it. Mismatched codes mean the member should close the page and report it to their admin. Any Claude sign-in prompt takes the work email, and in an organization picker the right entry carries the label "Enterprise 3P". "Continue in browser" helps when no page appears. This whole flow begins with the add-in's "Log in" button.